**How to treat the regulated-enterprise settings example**

The worked example "Managed settings for a regulated enterprise" in Anthropic's AI-native SDLC playbook (August 21, 2026) shows a Claude Code configuration that a platform team deploys and engineers cannot override. The playbook calls it "a starting point to tailor, rather than a recommendation to copy." Its reasoning is that every deny trades against capability, and the right balance depends on the data classification of the repo. The settings reference at code.claude.com/docs/en/settings documents every key, including the managed-only ones.